A nonprofit maintains a directory of 900 food pantries and asks Claude to write a script that visits every listed website to find dead links. Each connection fails, including those to sites that are known to be up. The script runs in Claude's code execution tool, whose container has internet access completely disabled for security. No outbound network requests are allowed, so the link check can't be done there. The same restriction means Claude can't download or install an additional package at runtime; only the pre-installed libraries are available.

The workable split is for the nonprofit's own server to visit the URLs and record the outcomes in a file. Claude can then process that uploaded file in the sandbox with pandas, which is pre-installed, and group the broken links by county.